# How to take a User out of an RBAC Group with curl

These steps call the Claude API's beta Remove RBAC Group Member endpoint from a shell. They apply to Claude Enterprise organizations only, and they do not work on groups that an identity provider provisioned (source type `"scim"`), because the API cannot change the membership of those groups.

**1. Collect the two IDs.** The URL holds two string path parameters: `rbac_group_id`, which identifies the RBAC (role-based access control) Group, and `user_id`, which identifies the User. Put them in shell variables, and keep the API key in `ANTHROPIC_API_KEY`.

```bash
RBAC_GROUP_ID=rbac_group_012rppKaSVsmTo6NqRDXQXNF
USER_ID=user_01WxYzAbCdEfGhJkMnPqRsTu
```

**2. Send the DELETE request.**

```bash
curl https://api.anthropic.com/v1/organizations/rbac_groups/$RBAC_GROUP_ID/members/$USER_ID \
    -X DELETE \
    -H 'anthropic-version: 2026-10-21' \
    -H "Authorization: Bearer $ANTHROPIC_API_KEY"
```

The API key travels as a Bearer token in the `Authorization` header. The `anthropic-version` header is an optional string on this endpoint, and this call sets it to `2026-10-21`.

**3. Confirm the result.** A 200 response carries a `BetaDeletedRBACGroupMember` object. For the IDs above, it looks like this:

```json
{
  "rbac_group_id": "rbac_group_012rppKaSVsmTo6NqRDXQXNF",
  "type": "rbac_group_member_deleted",
  "user_id": "user_01WxYzAbCdEfGhJkMnPqRsTu"
}
```

Check that `type` equals `rbac_group_member_deleted` and that `rbac_group_id` and `user_id` match the values from step 1.